Getting started with Claude is one of three items under "Start here" in the "Claude for personal use" collection on Claude Academy. It covers three topics: what Claude can do, how to write a first prompt (the message that tells Claude what you want), and how to set up a task that uses your own files and tools.